**What a successful service account member listing looks like**

A 200 response from the Claude API's beta List Service Account Workspace Members endpoint looks like this example:

```json
{
  "data": [
    {
      "created_by_actor_id": "created_by_actor_id",
      "implicit": true,
      "service_account_id": "service_account_id",
      "type": "service_account_workspace_member",
      "workspace_id": "workspace_id",
      "workspace_role": "workspace_admin"
    }
  ],
  "next_page": "next_page"
}
```

The member identifies the account with `service_account_id`, the workspace with `workspace_id` and the role with `workspace_role`. It also carries `created_by_actor_id` and a boolean named `implicit`. Its `type` value is `"service_account_workspace_member"`.